**Questions from a platform engineer adding a second MCP tunnel stack with Argo CD**

The engineer's cluster already runs a Claude Enterprise MCP tunnel stack named `mcp-tunnel`. The new stack will get its certificates through a setup token.

*Can the new Application also be called `mcp-tunnel`?*
No. Reusing the name can replace the stack that is running, so the existing install stays untouched. Something like `mcp-tunnel-3` works, and it stands in for `mcp-tunnel` in every step and command that concerns the new install, both in setup and afterward.

*Where does that name go in Argo CD?*
It names the Application and the Application's namespace. A colleague doing the same job on Docker Compose would give it to the deployment directory, the one holding `docker-compose.yaml`, since Compose takes a project's name from its directory.

*What happens to certificates when I sync?*
A full sync runs the setup component, which stores the certificates in a Secret that has the Application's name: `mcp-tunnel-3` in this case. Setup runs on each full sync, with two exceptions. It doesn't run when `setup.skip` is `true`, and it doesn't run when you use your own server certificate.

*If setup runs every time, does every sync need the setup token?*
It doesn't. Once the component has completed one successful run, it makes no API call on later runs, so subsequent syncs work without the token. The condition is a successful first run.

*Would the answers differ with our own CA?*
The naming answers hold either way. Later syncs are handled differently with your own CA, where `setup.skip: true` is set after the first sync.